**The scan found a concern in a plugin's files**

When the content scan of a plugin version finishes and rejects the files, you can either fix them or accept what was found. Fixing means editing the files and storing a new version, while accepting means allowing the failed scan in claude.ai. To decide, read `reason` in the version's `content_scan` object, which names the main concern. The Plugins API reports this outcome as `completed` with `fail`.